Sprint planning is tomorrow, and the maintainer of a library's book-acquisition agent needs concrete security tickets instead of a vague "harden it" task. The agent runs on Claude Managed Agents (beta), Anthropic's hosted surface for stateful agents.

Running `/claude-api managed-agents-secure` in Claude Code compares the agent with the guide "Secure your Managed Agents deployment". The subcommand belongs to the bundled `claude-api` skill, and its report has three parts:

- every setting that should change, along with the recommended value
- questions that only the maintainer can answer
- whatever the skill did not read

The first list converts into tickets, the second into discussion items, and the third shows what the review left uncovered. The skill changes nothing, so applying the recommended values is the maintainer's work.